**Period-end adjustments compared with reclassifications in the financial-statements skill**

Alongside its ASC 230 / IAS 7 cash flow notes, its balance sheet format and its indirect-method cash flow format, the `financial-statements` skill in the finance plugin of Anthropic's knowledge-work-plugins GitHub repository keeps two lists: eight common period-end adjustments and six reclassifications. The lists differ in emphasis.

Items on the adjustments list record or remeasure amounts for the period. Accruals capture expenses incurred but not yet paid, with AP (accounts payable), payroll and interest accruals as examples. Deferrals adjust prepaid expenses, deferred revenue and deferred costs. Depreciation and amortization is booked periodically from the fixed asset and intangible schedules. FX revaluation restates monetary assets and liabilities denominated in foreign currencies at period-end rates, the tax provision records both current and deferred income tax expense, and fair value adjustments mark investments, derivatives and other fair-value items to market.

Most items on the reclassifications list concern where an amount is presented. The results of discontinued operations are moved to a separate line item, and segment reclassifications ensure that transactions are properly classified by operating segment. One entry on this second list does record an amount: equity method adjustments record the share of investee income or loss for equity method investments.

Investments therefore appear on both lists, through fair value adjustments on the first and equity method adjustments on the second. The skill notes that it gives no financial advice and that qualified financial professionals should review statements before use in reporting or filings.